A contractor building a desktop video client for a language school has to pick a windowing toolkit, and the school's staff use a mix of Windows, Mac and Linux machines. She wants to know how the two usual candidates differ under the hood.

The Zoom Video SDK for Linux guide, part of the partner-built Zoom plugin in the anthropics/knowledge-work-plugins repository, compares Qt and GTK as GUI frameworks for SDK apps:

| Feature | Qt | GTK |
|---|---|---|
| Cross-platform | Yes (Windows, Mac, Linux) | Linux-focused |
| Video rendering | QPainter + QImage | SDL2 + Cairo |
| Threading | Qt signals/slots | Glib main loop |

Platform reach settles her case, since only Qt is listed as covering all three operating systems. The choice also fixes how she draws frames and organises threads: QPainter with QImage and signals/slots under Qt, or SDL2 with Cairo and the Glib main loop under GTK.